A ramp limit error on the Claude Messages API arrives as a 429 with error type `rate_limit_error`. It means that the organization's token usage on a model grew faster than allowed. A rate limit error has the identical type, so the distinguishing mark is `error.details.error_code`, which is set to `ramp_limit_exceeded`. The relevant part of the response looks like this:

```json
{
  "error": {
    "details": {
      "error_code": "ramp_limit_exceeded"
    }
  }
}
```